A hotel technology vendor splits its Claude API usage into several workspaces in one organization: one for guest chat, one for review summaries and one for staff scheduling. A hotel chain uses all three products, and the developer plans to register it with Anthropic three times, once for each workspace.

One registration is enough. A user profile, which attributes API traffic to a single end customer, belongs to the entire organization, so none should be created for a workspace. The hotel chain's one `uprof_` ID works on requests sent through the chat, summary and scheduling workspaces alike.

There is one exception: a workspace that has a different user profile attached. The chain's ID doesn't work on requests through such a workspace, and the vendor can neither replace nor remove the attachment.